**Decision guide: which Claude Managed Agents capability fits the requirement**

Self-hosted sandboxes and MCP tunnels were announced at Code w/ Claude London 2026, the first in public beta and the second in research preview. MCP stands for Model Context Protocol. The cases below match requirements to capabilities as Anthropic described them.

**The organization's own controls should cover tool execution.** Choose a self-hosted sandbox, an execution environment that the customer configures. The customer's network policies, audit logging and security tooling apply to it, and files and repositories don't leave the customer's perimeter.

**The work is compute-heavy.** This also points to a self-hosted sandbox, because the customer decides the compute sizing and the runtime image.

**The agent has to reach an MCP server on a private network.** Use an MCP tunnel, which provides that reach without exposing the server to the public internet. The customer deploys a lightweight gateway that opens one outbound connection. No public endpoints or inbound firewall rules are involved, and encryption is end to end.

**The project uses the Messages API.** MCP tunnels are supported there as well as in Managed Agents.

**Tools and services should both stay inside company boundaries.** Combine the two. According to Anthropic, together they place the agent's tool execution environment and the services it reaches within the enterprise's established boundaries.

Two conditions affect planning for MCP tunnels. Access had to be requested when they were announced as a research preview, and organization admins are the people who manage them, from the Claude Console.